A recruiter answers dozens of candidate and hiring-manager emails each day. She keeps a text file of stock paragraphs to paste in, but the results sound stiff, and she wants to read every message herself before it goes out.

Claude for Outlook fits both wishes. The add-in, generally available on Pro, Max, Team, and Enterprise plans, drafts replies, reply-alls, and forwards. If she lets Claude learn her voice, the drafts are written in it. Each draft lands unsent in Outlook's compose pane, where she can read it, edit it, and send it herself.

To use it, she opens the candidate's email, selects the Claude button, and asks for, say, a reply-all confirming the interview panel. The draft then waits in the compose pane until she decides what to do with it.